"My script runs, but how does it find out which command or file it was called about?" asks Priya, a computer science student writing her first Claude Code plugin.

The examples in "Advanced Hook Use Cases", the advanced reference of the plugin-dev toolkit's hook-development skill, answer this the same way each time. A command hook, meaning a hook that runs a script, receives JSON on standard input. The script stores it with `input=$(cat)` and then uses jq to pull out the field it needs:

```bash
#!/bin/bash
input=$(cat)
command=$(echo "$input" | jq -r '.tool_input.command')
file_path=$(echo "$input" | jq -r '.tool_input.file_path')
tool_name=$(echo "$input" | jq -r '.tool_name')
```

The validation examples read `.tool_input.command` for a Bash command, and the caching example reads `.tool_input.file_path`. A PostToolUse example reads `.tool_name` and also `jq -r '.tool_result'`. Priya picks whichever field her check depends on.